`client.Beta.Agents.New`, in the Anthropic Go SDK, creates the reusable, versioned agent that Claude Managed Agents sessions run on. Its counterpart, `client.Beta.Sessions.New`, starts a session that refers to that agent. Both calls live under the SDK's `Beta` namespace. Agents persist, so production code creates one during setup, stores its ID, and keeps agent creation out of the request path.

```go
agent, err := client.Beta.Agents.New(ctx, anthropic.BetaAgentNewParams{
    Name:  "Release Notes Writer",
    Model: anthropic.BetaManagedAgentsModelConfigParams{ID: "claude-opus-5-6"},
})
if err != nil {
    panic(err)
}

session, err := client.Beta.Sessions.New(ctx, anthropic.BetaSessionNewParams{
    Agent:         anthropic.BetaSessionNewParamsAgentUnion{OfString: anthropic.String(agent.ID)},
    EnvironmentID: environment.ID,
})
if err != nil {
    panic(err)
}
fmt.Println(session.ID)
```